Setting up a Slack channel for Claude Tag (Claude as a Slack teammate), removing one, or changing settings requires `write:claude_tag` on an Enterprise Admin API key. That scope also covers Bundles, the named sets of access Claude can use in a channel or workspace: attaching them, detaching them, and editing their instructions, repositories, plugins, credentials and domains. Viewing Bundles and Slack settings through the Claude Tag API falls under `read:claude_tag`.